**My university SSO login for Claude keeps failing. Who can fix this?**

Contact your university's dedicated support channel. For Claude for Education, the SSO (single sign-on) configuration is managed by the Primary Owner or an Owner on your university's account, so it is controlled on the university's side. The same support channel is the place to go for login problems in general, so use it to troubleshoot whether the failure happens during the SSO step or elsewhere in signing in to your university-sponsored account.